**Q: I expected my own span and the Claude API span to sit side by side in the trace as siblings. Have I got the hierarchy wrong?**

Yes. When an Anthropic SDK call is made inside one of your application's OpenTelemetry spans, the spans nest three levels deep:

1. Your application span is the outermost one.
2. The SDK span sits inside your application span.
3. The Claude API span sits inside the SDK span.

Suppose a Python function opens a span named `draft_reply` and calls `client.messages.create(...)` within it. The trace reads `draft_reply`, then the SDK span, then the API span. The SDK span is therefore the middle level between your span and the API span. This shape depends on making the call while your span is the current one.